Deep into a long session, a developer wants Claude to start answering more briefly. Adding that sentence to the system prompt would invalidate the cached conversation. In Anthropic's test at about 100,000 cached tokens on Claude Sonnet 5.5, Claude Opus 5.5 and Claude Fable 5.1, such an edit ran as high as $1.26 USD, while putting the same words in a message topped out at $0.026 USD, a gap of roughly 25 to 50 times. The cache-preserving route on the Claude API, for models confirmed to support it, is a mid-conversation system message.